**I assumed a Claude Code marketplace had to be a public repo with just a plugin or two in it, and that installing it was always up to each developer. Is that right?**

None of those limits apply. A Claude Code plugin marketplace, meaning a repository with a `.claude-plugin/marketplace.json` file that catalogs your plugins, can live in a private repository. The people who have access to it are the ones who can register it and install from it.

The catalog can also hold as many plugins as you want to list, each as its own entry in the file. And adoption doesn't have to be left to individuals, because an administrator can require the marketplace on every machine.